**Final result that says the work continues**

A final result reporting that work continues is the pattern for long jobs under programmatic tool calling on the Claude Messages API. Claude's code waits about 4 minutes for a tool result, and its calls can't be async, so `status: "running"` is unavailable. Within those 4 minutes, send an ordinary `tool_result` that describes the state of the job:

```json
{ "type": "tool_result", "tool_use_id": "toolu_04", "content": "Migration 58 has started and is still in progress." }
```

Claude then gets the job's output from a later tool call.